**Adding or removing tool approvals for self-hosted sessions**

To let `bazel` and `yarn` commands and `mcp__internal__*` tools run unprompted in a Claude Code self-hosted environment (Team and Enterprise public beta), add rules from the runner's wrapper script, after `"$@"`. They supplement the control plane's rules, since repeated list flags accumulate instead of replacing each other. The flag that adds approvals is `--allowed-tools`:

```bash
exec "$CLAUDE_RUNNER_CLAUDE_BIN" "$@" --allowed-tools "Bash(bazel *) Bash(yarn *) mcp__internal__*"
```

Taking a tool away, even one that some other rule permits, is the job of `--disallowed-tools`, appended in the same position.